Code that embeds GPL code cannot be released under MIT, since the combined work must be GPL. Catching that kind of mismatch before a project is open-sourced means comparing the license chosen for release against the license of each embedded dependency. That comparison opens Step 6, the outbound check, of the `/oss-review` skill in the ip-legal plugin of Anthropic's claude-for-legal repository, and it applies only when the team is reviewing its own code for release.